Kofi, a platform engineer, has three chores that he wants done every single time. Claude Code should begin each session with fresh project context, every shell command it runs should be recorded, and edited files should be formatted so that CI stops failing on style. Reminding Claude in each prompt is tedious.

Hooks are the right tool, because they deterministically run logic at points in the agent lifecycle. Each of Kofi's chores matches a common pattern:

| Event | Use |
| --- | --- |
| `SessionStart` | Dynamically load context each time Claude starts |
| `PreToolUse` | Log every bash command the model runs |
| `PostToolUse` | Auto-format code after Write/Edit to prevent CI failures |

Kofi does not need to write the configuration from scratch. The suggested way to get started is to ask Claude to add the hook, for example by requesting a `PreToolUse` hook that logs bash commands.